**"We can only allow entire organizations"**

That was the reply from the Google Cloud admins at a supermarket group when a developer on the shelf-restocking app asked them for an exception. His command for linking the project in Anthropic's Verification Portal had failed with "not in permitted organization", and he had requested that the project be allowed to grant a role to Anthropic's verifier service account.

The block is a domain-restricted sharing policy, which permits IAM grants only to the organization's own members. When that policy can allow only whole organizations, the admins need an ID to allow, and the Anthropic account team provides it on request.

Timing matters afterward. A change to the policy can take up to 15 minutes to apply, so the command may still fail right after the admins save it. He should allow for that delay and then run the command again.